**Rolling one Bundle out to dozens of channels. Any places the API won't touch?**

*One of them is where Claude handles on-call.*

On-call setups are the exception to plan for. The Claude Tag API (beta, Claude Enterprise organizations only) has two limits here:

1. It can't attach or detach the Bundle that belongs to an on-call setup.
2. It can't change attachments where that setup manages the Slack channel or workspace.

The second limit is the one that affects your rollout. It concerns the place, so your own Bundle (a named set of access for Claude) can't be attached or detached by API in a channel or workspace that the on-call setup manages. Leave those out of the loop. Also remember that attaching never sets a channel up.